# Test plan: file access in a multi-domain Agent Skill

**Purpose.** Authors of Agent Skills should test file access patterns, which means sending real requests and confirming that Claude can navigate the Skill's directory structure.

**Skill under test.**

```text
bigquery-skill/
  SKILL.md          (overview, points to reference files)
  reference/
    finance.md      (revenue metrics)
    sales.md        (pipeline data)
    product.md      (usage analytics)
```

**Background.** The Skill depends on progressive disclosure: startup places only its frontmatter `name` and `description` in the system prompt, and Claude fetches files from the filesystem with bash Read tools when a task requires them.

**Test 1: a revenue question.** Ask about revenue. The expected path is that Claude reads `SKILL.md`, finds the pointer to `reference/finance.md`, and calls bash to read that file alone. `sales.md` and `product.md` should remain unopened, consuming zero context tokens.

**Test 2: the other domains.** Repeat with a pipeline question and a usage analytics question, and check that each request reaches its matching reference file.

**Test 3: a larger bundle.** Add a complete API document or a large dataset, then rerun Test 1. Bundled files use no context tokens until Claude reads them, so an unopened addition should add no context cost. This property is the reason authors are encouraged to include comprehensive resources such as full API docs and extensive examples.

**Test 4: a utility script.** If the Skill gains a script, confirm that the instructions lead Claude to run it through bash. Only the script's output then consumes tokens, and its source code stays out of context.

**Reading the results.** An unexpected reading order may mean the structure is less intuitive than intended. A file read repeatedly may belong in `SKILL.md` itself.